Some teams want agents to answer questions about their code without ever writing to it. Self-hosted Claude Managed Agents handles this through an omission in the server's settings file. Name the Git host so that sessions can clone from it, and give no list of pushable branches:

```yaml
git:
  allowed_hostnames:
    - github.com
```

The setting that is present is `git.allowed_hostnames`, and the one deliberately absent is `git.allowed_push_refs`.